**I'm new to Terraform and just added an `anthropic_rbac_role` data block with Anthropic's provider. What information do I actually get back about the role?**

Five read-only attributes come back from the `anthropic_rbac_role` data source in the Anthropic Terraform provider (`anthropics/anthropic`, in public beta):

- `id`: the ID of the RBAC (role-based access control) Role.
- `display_name`: the role's name.
- `source`: whether the role is built-in or custom.
- `created_at`: when the role was created.
- `updated_at`: when the role was last updated.

Four of them are Strings, while `source` is a set of nested attributes. Read-only means that you can reference these values elsewhere in your configuration but cannot set them. The one value you do set is the required `rbac_role_id` argument, which selects the role.